How an MCP client stops receiving events depends on the delivery mode. With poll, it makes no further `events/poll` calls, and nothing else is needed. With push, it closes or cancels the `events/stream` request that the subscription belongs to. Only webhook delivery has a dedicated method for this in SEP-3415, the Events extension proposal (created 2026-10-05, status Final), and that method is `events/unsubscribe`.